**PowerShell and CMD as starting points for a Windows install of Claude Code**

PowerShell and CMD both work for installing Claude Code on native Windows, and neither has to be run as Administrator. The choice affects only which install command you run. PowerShell shows a prompt like `PS C:\Users\YourName>` and takes this command:

```powershell
irm https://claude.ai/install.ps1 | iex
```

CMD shows `C:\Users\YourName>`, without the `PS`, and takes this one:

```batch
curl -fsSL https://claude.ai/install.cmd -o install.cmd && install.cmd && del install.cmd
```